**TypeScript Claude Agent SDK: binary delivered through optional dependencies**

The TypeScript Claude Agent SDK (`@anthropic-ai/claude-agent-sdk`) installs its native Claude Code binary through npm optional dependencies. An install that skips them gets no binary, even on a supported platform. This command is an example:

```bash
npm ci --omit=optional
```

Two fixes exist. One is to reinstall without skipping optional dependencies. The other is to install Claude Code natively and set `pathToClaudeCodeExecutable` to its path.